**Q: I'm planning two separate agents in Go, one with Anthropic's agent toolset and one for my MCP server, and I'd coordinate them myself. Is that split necessary in Claude Managed Agents?**

You don't need two agents for that. A single agent can hold the agent toolset (which includes tools such as web fetch and web search) and an MCP toolset (the tools of a declared MCP server). In the Go SDK, each becomes its own element of the `Tools` slice, with one union variant set per element:

```go
Tools: []anthropic.BetaAgentNewParamsToolUnion{
    {
        OfAgentToolset20260401: &anthropic.BetaManagedAgentsAgentToolset20260401Params{
            Configs: []anthropic.BetaManagedAgentsAgentToolConfigParamsUnion{
                {OfWebSearch: &anthropic.BetaManagedAgentsWebSearchToolConfigParams{Enabled: anthropic.Bool(false)}},
            },
        },
    },
    {
        OfMCPToolset: &anthropic.BetaManagedAgentsMCPToolsetParams{
            MCPServerName: "github",
        },
    },
},
```

This fragment belongs in `anthropic.BetaAgentNewParams`, and `"github"` is the `Name` of a server that the same agent declares in `MCPServers`.